**Checklist: keeping keys and tokens where they belong when you use Terraform with the Claude API**

Go through these items before running the Anthropic Terraform provider, which is in beta, against the Claude API.

- [ ] **No key or token appears in a `provider "anthropic"` block.** A saved Terraform plan would hold whatever key or token the block contains. A block like this one carries no secret:

```hcl
variable "organization_id" {
  type = string
}

provider "anthropic" {
  organization_id = var.organization_id
}
```

- [ ] **You know whether `ANTHROPIC_API_KEY` or `ANTHROPIC_AUTH_TOKEN` is exported.** For the block above, either variable would silently override all `ant` profiles, including the login you meant to use. A block that sets `profile` is not overridden.

- [ ] **An admin token can't reach a proxy.** This item concerns runs with an organization-level credential, the kind that organization resources need. When `ANTHROPIC_BASE_URL` points at a proxy or gateway, the provider can send the admin token to it. Prefix each command, as in `env -u ANTHROPIC_BASE_URL terraform apply`.

- [ ] **A reused `admin` profile has the right base URL.** Signing in again with `--base-url` doesn't change a profile that already exists; the profile keeps the base URL from its first login. After the `org:admin` login, run `ant profile set base_url https://api.anthropic.com --profile admin`.

- [ ] **An API key is in use only because nothing else works.** The preferred credentials are `ant auth login` for a person at a terminal and a Workload Identity Federation profile for a pipeline.